# Worked example: reviewing a Claude Cowork rollout

An Owner of a Claude Enterprise organization has been asked two questions about Claude Cowork. Leadership wants to know how much people use it and what they get out of it. Each question calls for a different analytics tool.

**Question 1: how much is Cowork used?**

The company keeps its metrics in an internal reporting tool, so the Owner turns to the Analytics API. On Enterprise plans, this API provides programmatic access to the same usage and engagement metrics that the analytics dashboard shows. Cowork analytics are available through it next to Chat and Claude Code data, which lets the team place all three products in one report. The Owner asks the Primary Owner to enable the API and create a key, because only that role can do so.

**Question 2: what do people get out of it?**

For this one the Owner asks users directly. She clicks her initials in the lower left corner, selects Analytics, and opens Surveys. The Surveys feature puts short questions in front of users inside the product, where they appear as a small card in Cowork or chat.

**Reading the results**

Analytics > Surveys presents the answers in aggregate. The Owner checks the response rate to see how many people replied. She then uses the breakdown by surface and by group to see how answers differ across them. Each survey has its own CSV export, so she downloads the file and attaches it to the review beside the Cowork metrics from the API.